# Troubleshooting Guide: Common Zoom Layers API Problems

The Layers API in the Zoom Apps SDK draws immersive layouts and camera overlays. The checks below come from its reference in the Zoom plugin of the anthropics/knowledge-work-plugins repository.

**The immersive view will not start.** Confirm that the user is the meeting host, because nobody else can set the rendering context to immersive. Confirm also that no immersive context is already running. Only one can exist at a time, and trying to open a second fails with an error.

**Other participants have not moved into the layout.** The host has to transition them with `sendAppInvitationToAllParticipants`.

**Another person's video cannot be drawn.** Check the view. In camera mode, `drawParticipant` is limited to the current user. Drawing any participant is possible only in immersive mode.

**A drawn element needs a new position or size.** The Layers API offers no in-place update. Moving, resizing or adjusting an element always means clearing it and then redrawing it:

```javascript
await zoomSdk.clearParticipant({ participantUUID: uuid });
await zoomSdk.drawParticipant({ participantUUID: uuid, x: 100, y: 200, width: 640, height: 480, zIndex: 1 });
```

**The capability list was copied from the official guide.** Look for `clearWebview` with a lowercase "v", which the plugin's reference says appears in one of the guide's config examples. Replace it with `clearWebView`, the camelCase spelling that matches the real method name.